**Tax and VAT IDs in Claude Team plan signup**

An organization that signs up for a Claude Team plan may be able to enter its Tax or VAT ID (VAT stands for value-added tax) as part of the signup process. Not every organization gets this option, because its availability depends on the organization's location.

The order of the signup steps reflects this dependence. Address information comes first. If that address is eligible for tax purposes, a field for the Tax or VAT ID then appears. An address that is not eligible does not bring up the field, so two companies in different locations can see different signup forms for the same Team plan.

Where the field does appear, it is optional. An organization that chooses to use it types the ID into the field, and when the ID has been entered correctly, the signup can proceed.

Addresses matter for tax on a Team plan in a second way as well: the billing address determines the plan's tax jurisdiction, meaning the place whose tax rules apply. Anthropic's Help Center article "Understanding your billing address and tax calculation" explains how to view or update the billing address.

The signup sequence for the ID therefore has four parts:

1. The person signing up for the Team plan enters the address information.
2. The optional Tax or VAT ID field appears if the address is eligible for tax purposes.
3. The person enters the ID in that field.
4. A correctly entered ID allows the signup to continue.